**So if the skill looks up an OpenSciEd lesson, my plan will contain OpenSciEd's own prompts and discussion questions, copied over. Have I got that right?**

It should not. The `k12-lesson-plan-creation` skill in Anthropic's k12-teacher-skills repository forbids reproducing OpenSciEd student-facing text, investigation prompts or discussion questions verbatim. They must be rewritten as original content.

What Claude is told to extract from the OpenSciEd materials in the Learning Commons Knowledge Graph is a set of six items:

1. The unit anchoring phenomenon
2. The unit driving question
3. The lesson's investigative phenomenon or question
4. The lesson's position in the unit storyline
5. Which SEP(s) and CCC(s) are foregrounded
6. Any specific routines or activity structures used